Five tools named `get_guide`, `get_guides`, `get_current_context`, `generate_image` and `fetch` sit alongside the project, database and publishing tools of an app-building plugin in the Claude marketplace. The plugin is Floot, through which Claude writes an app's code in a Floot project and puts it online. Its marketplace listing shows each of the five by name.